A script that Devon wrote to tidy his organization's list of trusted identity providers sends an Admin API key with every request, and he plans to add a step that retires one provider.

That step needs a different credential. The Claude API's Archive Federation Issuer endpoint, `POST /v1/organizations/federation_issuers/{federation_issuer_id}/archive`, archives a federation issuer (a registered external OIDC identity provider), and it does not accept Admin API keys. It requires an OAuth access token that carries the `org:admin` scope.

Devon can get such a token in two ways. One is the login command:

```bash
ant auth login --scope org:admin
```

The other is a workload identity federation rule. Whichever route he picks, the token goes in the request's `Authorization: Bearer` header.